Over lunch, a colleague tells the developer of an apartment-maintenance ticket bot that one of Claude's first-party products lets people change the effort setting mid-chat and still reuses the earlier prompt at no penalty. The bot calls the Claude API directly, and its developer is tempted to copy the trick.

That observation should be treated as untested. Reports from first-party product surfaces about keeping the prompt cache (the stored prompt prefix that later requests reuse) do not transfer to API customers, because the serving path differs. On the Messages API, a mid-conversation change of top-level effort can invalidate all or part of the cache.

The check is an API-side probe: run a cached conversation through the API, make the change in question, and see whether `cache_read_input_tokens` in the responses holds up or drops.